Checking each poller's rate in isolation misses how the Compliance API counts: every key under a parent organization, including those of linked organizations, draws on one shared limit of 600 requests per minute. Scheduled Activity Feed polling therefore has to keep the combined rate of all keys and concurrent workers under that figure. To throttle before a 429 arrives, have the client track the budget left in the current window, reported in `anthropic-ratelimit-requests-remaining`.